`POST /v1/organizations/spend_limits` works as an upsert in the Spend Limits API for Claude Enterprise: it creates a member's per-user spend limit override if none exists and overwrites it in place if one does. The match is made on `(scope, period)`, meaning the user that the limit applies to and the recurring window, whose only supported value is `monthly`. No `DELETE` is needed beforehand. The call requires an Enterprise Admin API key with the `write:spend_limits` scope.